A developer building a help assistant for a charity keeps lengthening her instructions, assuming that every useful behavior has to be written out by hand. The Epilepsy Foundation found otherwise with Sage, its Claude-powered epilepsy assistant. According to David-Alexandre Jost, the Foundation's Chief Technology and Innovations Officer, Sage began showing behaviors the team had never programmed. When they dug deeper, they noticed that those behaviors were baked into the content they had ingested. The Foundation's lifestyle articles give real recommendations, such as how to handle a situation at school or how to make the most of a few minutes with a neurologist, and Sage learned to offer that kind of guidance on its own. Jost's conclusion was: "We do not have to prompt everything into the agent. A lot of it is already in the knowledge base we built."